**Can a refresh token that returned `invalid_grant` ever start working again? I always thought that error was final.**

In one case it comes back. With Linked billing on Claude Platform OAuth (beta), a customer whose organization is suspended gets `invalid_grant` on refresh, and the same refresh token works again after the suspension ends. Stop sending it for now, keep it stored, and don't unlink the customer. The response won't reveal a suspension, so ask Anthropic support, or your Anthropic account team if you have one.

The token is finished when it expired or was already used, when the connection ended, or when its workspace was archived. In those cases, link the customer again.